**Which callbacks does a custom video source need in the Zoom Video SDK for Windows, and where does the object for sending frames come from?**

A virtual video source implements `IZoomVideoSDKVideoSource`, which has five callbacks in the Windows API reference of the partner-built Zoom plugin (anthropics/knowledge-work-plugins). The sender arrives in `onInitialize`, which supplies an `IZoomVideoSDKVideoSender*`, a list of supported `VideoSourceCapability` values and a suggested capability. `onPropertyChange` passes the supported list and a suggested capability without a sender. The other three, `onStartSend()`, `onStopSend()` and `onUninitialized()`, take no arguments.

```cpp
class IZoomVideoSDKVideoSource {
public:
    virtual void onInitialize(IZoomVideoSDKVideoSender* sender,
                             IVideoSDKVector<VideoSourceCapability>* supportCapList,
                             VideoSourceCapability& suggestCap) = 0;
    virtual void onPropertyChange(IVideoSDKVector<VideoSourceCapability>* supportCapList,
                                 VideoSourceCapability suggestCap) = 0;
    virtual void onStartSend() = 0;
    virtual void onStopSend() = 0;
    virtual void onUninitialized() = 0;
};
```